**The `Elicitation` hook and MCP tasks in VS Code and the desktop app**

An `Elicitation` hook that accepts the request prevents a cancellation in Claude Code's VS Code extension and local desktop app sessions. It matters for an MCP task, a long job run by a Model Context Protocol server, that asks questions. Without such a hook, Claude Code asks the server to cancel the task if you decline or if no form or prompt opens. A claude.ai connector's task in the desktop app is the exception to this rule. For other tasks that ask questions, use a terminal session.